**`sudo apt install ./claude-desktop_*.deb`**

This command installs a downloaded Claude Desktop `.deb` package on Linux, where the app is in beta. Run it from the directory that contains the file:

```bash
sudo apt install ./claude-desktop_*.deb
```

Opening the file with a software installer such as GNOME Software works as well. The apt error `E: Unsupported file ./claude-desktop_*.deb given on commandline` means the wildcard pattern matched no `.deb` file in the current directory. In that case, confirm the download completed and run the command again from the directory holding the file.